# Peer review of a draft Tier 2 request for an MCP SDK

A maintainer of a Tier 3 (Experimental) Model Context Protocol (MCP) SDK shared this hypothetical draft before requesting Tier 2 (Commitment to Full Support).

```
Request: Tier 2
To be filed in: our SDK's repository
Latest version: 1.0.0-rc
Conformance: 76% (counts skipped and disputed tests as failures)
Type labels: none, we use GitHub's native issue types
Roadmap: none
```

**Where to file.** The issue belongs in `modelcontextprotocol/modelcontextprotocol`, with supporting evidence, after a self-assessment. The SDK Working Group then approves or not, makes the final assignment and records its rationale.

**Version.** Tier 2 needs at least one stable release, a published version explicitly marked as production-ready. The `-rc` suffix is a pre-release identifier, like `-alpha` and `-beta`; a plain `1.0.0` is the standard example of what qualifies. The conformance threshold must be passed on the latest stable release.

**Pass rate.** Recalculate it. Only required tests for the targeted specification version count. Leave out pending or skipped tests, experimental-feature tests, tests labeled `disputed` until resolved, and legacy backward-compatibility tests unless you claim legacy support. The bar is 80%.

**Labels.** Native issue types satisfy the type requirement, so `bug`, `enhancement` and `question` labels are unnecessary here.

**Roadmap.** Publish a plan toward Tier 1 or explain why the SDK stays in Tier 2.

**Missing evidence.** Show basic documentation of core features, a published dependency update policy, new protocol features within 6 months, triage within a month, and critical (`P0`) bugs resolved within two weeks.